**plan-zoom-product**

`plan-zoom-product` is a skill in the Zoom plugin, a partner-built Claude plugin in the anthropics/knowledge-work-plugins GitHub repository. Its job is to choose the right Zoom building surface for a use case and to explain the tradeoffs clearly. The skill is meant for the moment when a user has a specific product idea or integration goal and must decide among nine options: Zoom REST API, Webhooks, WebSockets, Meeting SDK, Video SDK, Zoom Apps SDK, Phone, Contact Center or MCP.